Priya maintains the CI for a small logistics startup. Her team has a Node tool server, and she wants Claude to use it during an automated GitHub run. She isn't sure whether she has to commit a configuration file or can keep everything in the workflow.

Both approaches work with the Claude Code Base Action (`anthropics/claude-code-base-action@beta`), the GitHub Action that runs Claude Code inside a workflow. MCP configuration, which describes the servers whose tools Claude can use, goes through the `--mcp-config` flag. That flag belongs in the `claude_args` input, which passes arguments directly to the Claude CLI.

A path to a JSON file:

```yaml
claude_args: |
  --mcp-config "path/to/mcp-config.json"
  --allowedTools "Bash(git:*),Read,Glob,Grep"
```

An inline JSON string:

```yaml
claude_args: >-
  --mcp-config '{"mcpServers":{"server-name":{"command":"node","args":["./server.js"],"env":{"API_KEY":"your-api-key"}}}}'
  --allowedTools "Bash(git:*),Read,Glob,Grep"
```

Priya picks the inline form, which needs no separate file.